Homebrewers chat with a supply store's Claude assistant to build a beer recipe, covering batch size, then grain, then hops, then yeast. The developer has whole conversations saved as test inputs but can't decide what a score should attach to.

An eval of a multi-turn Claude conversation has three options: grade the final response only, grade each assistant turn independently, or grade the trajectory as a whole. The default is to grade the conversation's outcome, here whether the finished recipe fits what the brewer asked for. Per-turn grading is for cases where someone explicitly wants it, because it has a blind spot. Suppose an early turn records the wrong batch size. The later hop quantities can look fine on their own while resting on that error, and per-turn grading would call them "good" when the conversation isn't.